Halfway through a holiday campaign, Aisha notices that far less than half of the money has been spent. She is the media buyer, the campaign runs in Google Display & Video 360 (DV360), and her client wants to know whether spending is on track for the dates booked.

Display & Video 360 Skills - Automations.app, a plugin in the Claude marketplace with 12 AI agent skills for DV360, includes `dv360-budget-pacing` for this problem. According to the plugin's listing, the skill diagnoses DV360 insertion-order and line-item budget pacing using a flight-aware spend forecast. It therefore covers both levels where Aisha might find the shortfall, insertion orders and line items, and the spend forecast behind its diagnosis takes the flight into account.

The skill comes with the plugin, which Aisha adds through "Add to Claude" on its marketplace listing.